`--permission-mode auto` changes how uncovered tool calls are handled, according to the CLAUDE.md of anthropics/claude-agent-sdk-typescript. If a tool call needs permission and the allowed tools do not cover it, the call runs only if Claude Code's safety review passes it. The same file adds two instructions for workflow steps in this mode: allow only the tools the job needs, and keep any `--disallowedTools` list a step has.